**Composer line for a PHP Docker build that calls Claude**

*Writing the Dockerfile for a PHP worker that will call the Claude API. I put `composer require "anthropic-ai/sdk"` in my notes. Is that the whole install command?*

The install command for Anthropic's official PHP SDK lists a second package. It names the SDK, `anthropic-ai/sdk`, and Guzzle, `guzzlehttp/guzzle`, together:

```bash
composer require "anthropic-ai/sdk" "guzzlehttp/guzzle"
```

Update your notes to that line. If the worker later moves to a cloud platform, another package joins the list: the Amazon Bedrock client needs `aws/aws-sdk-php` to read AWS credentials from the environment, and the Google Vertex AI client needs `google/auth`.